The shared text and the essential question of a differentiated English language arts lesson are stored together under a single key. When Anthropic's `k12-lesson-differentiation` skill, published in the anthropics/k12-teacher-skills repository on GitHub, applies the ELA mapping from its `references/ela.md` file and writes `differentiation.json`, it places that pair of text and question in `shared.anchor_task`.